**Downloaded an older chat image via the Compliance API. It's a JPEG, the dimensions look different, and the location data is gone. Bug?**

That matches the expected behavior. When you call `GET /v1/compliance/apps/chats/files/{claude_file_id}/content` on Claude's Compliance API for an image file created before December 15, 2026 (UTC), you usually receive a JPEG copy rather than the original. The same usually happens for any image whose original is unavailable. That copy may be resized, and it has no embedded metadata such as location or Content Credentials. Original files with their metadata are returned for images created on or after December 15, 2026 (UTC), provided the original is available.